**Q: No guests in the member list, so the Claude Tag guest policy can't be why Claude isn't answering in our Slack Connect channel. Correct?**

Don't rule it out. The `guest_policy` setting in the Claude Tag API (beta, for Claude Enterprise organizations) normally governs what Claude does while a Slack guest is in the channel. Shared channels are an exception. In a channel shared through Slack Connect or across an Enterprise Grid, the policy's guest restrictions can apply with no guest present. Read the channel with `include_inherited=true` and inspect `guest_policy`. The value `{"type": "restrict"}` means that Claude doesn't answer, and it is the value that applies when no level sets one.